Structured outputs reach beyond the Claude API with the same stable status. The feature, which makes Claude's responses follow a schema, is also stable on Amazon Bedrock, Amazon Bedrock (bedrock-runtime), Claude Platform on AWS, Microsoft Foundry, Claude Models on Google Cloud (Anthropic managed) and Claude Models on Google Cloud (Google managed).